A problem one understands and the will to solve it are what shipping real software now takes, in Anthropic's framing, while a computer science (CS) degree or an engineering team is no longer required. Anthropic attached this claim to a track that promised working demos and real code, along with the techniques behind each. That track was the Builder stage of Code with Claude: Extended Tokyo, scheduled for 11 June 2026.